**Who records tool executions when a Managed Agents sandbox runs on our own infrastructure, and what's my part in it?**

The Anthropic SDK records them. A self-hosted sandbox runs the tools itself, so the Claude API supplies no spans for those tools. They come from the environment worker in the Python, TypeScript, or Go SDK.

Your part has two steps. First, set up SDK tracing in the process that runs the worker: install or upgrade the SDK, register an OpenTelemetry tracer provider, point an OTLP exporter at your observability platform, and configure the SDK's tracing options. Second, allow network traffic from the sandbox to that platform or to your OpenTelemetry Collector, since the spans are exported from there.